**Q: My Voluum account is cluttered with old stuff. Does the Claude plugin have anything for putting things away or clearing them out?**

It does. The Claude marketplace listing for the Voluum plugin includes six archive tools, one per object type: `archive_affiliate_networks`, `archive_campaigns`, `archive_flows`, `archive_landers`, `archive_offers` and `archive_traffic_sources`. Between them, those names cover affiliate networks, campaigns, flows, landers, offers and traffic sources in Voluum, the performance-marketing tracking and analytics platform. Separately, the listing includes a tool called `clear_integration_mappings`, which by its name clears integration mappings. Before using any of these, keep in mind that the plugin uses your own Voluum OAuth login and acts on your behalf against the live Voluum API.